After an unwanted page or a missed one from the oncall-kit's Claude agent, an engineer can see how the criteria were evaluated, because each decision to page or not to page is recorded with its reasoning. The dispute belongs in the channel, and any change to a threshold is made through a pull request to the policy file `ONCALL.md`. The record of those decisions is `paging-log.md`.